**Q:** A good prompt is a good prompt, isn't it? If my rewrite adds points on one Claude model, I assume every Claude model gets about the same lift.

**A:** Measurements say otherwise. On two model families, prompt hillclimbing produced gains of +30 and +15 points, and each gain was specific to the model it was tuned on. A further warning came from one newer model, whose failure mode could not be addressed through the prompt at all. Those figures come from representative benchmark evals, so measure on your own eval before relying on their size. For an eval-driven cost search on the Claude API, this is the reason to freeze the model first and tune the prompt against that model alone.